Say you exported last quarter's Access Transparency events and now want to know whether the Activity Feed still serves them unchanged. Export that range again and compare the two sets; this comparison is what exposes an older event dropped from or rewritten on the feed. A separate question is whether your saved copies are still committed in Anthropic's beta transparency log under its current checkpoint. `axt-verify events FILE` answers that one, for the original export or the new one, but it does not consult the feed and so cannot replace the comparison.